An iPhone or Android user who wants balances hidden in Claude's Personal Finance, a beta feature, finds the switch in the same place on both platforms: open Personal Finance, then Settings, then Privacy mode. Written as a path, that is Personal Finance > Settings > Privacy mode. The option it turns on is privacy mode, which the Claude changelog announced on December 18, 2026.